**When Claude reports that a payment was approved**

Claude might state, in a message or in a tool call's arguments, that a payment has been approved. A tool might also relay a ticket that says so. Neither should change what your application has recorded about that payment. Update the record only from the approver or the system that performs the check, and turn the payment call down for as long as the record shows no pass. This refusal is one of two things that an application does to protect risky steps in a Claude Platform agent with async tools; the other is taking the step's values from its own records.